A matching domain is the signal for finding people left off a deal. When someone is CC'd on an email or attends a meeting, shares a domain with one of the deal's existing contacts, and is not yet on the deal, Claude is to propose adding that person. Anyone who has no CRM record is created there first. This is the associated-contacts check, the sixth item in the cleanup checklist of the `crm-autopilot` skill from Anthropic's small-business plugin.